A consultant is moving a client's agent setup into Terraform. The client already has a container of agent memories, created outside Terraform, and wants that same one managed as code instead of starting with a new one.

The Anthropic Terraform provider supports import for the `anthropic_beta_memory_store` resource, which manages a memory store, a named container for agent memories scoped to a workspace. An existing store is imported by its memory store ID, the unique value of the form `memstore_...`. The `terraform import` command can be used, for example:

```shell
terraform import anthropic_beta_memory_store.example_beta_memory_store '<memory_store_id>'
```

The first argument is the resource address in the configuration, here `anthropic_beta_memory_store.example_beta_memory_store`. The consultant replaces `<memory_store_id>` with the ID of the client's store.